**Display defaults and limits for Claude's thinking**

Thinking in the Claude API is the reasoning that Claude does before it answers, and its configuration includes display defaults. The `display` value concerns how much of that reasoning is shown, and it has no effect on billing: every `display` value produces the same bill. Requests that use thinking are also subject to certain limits. In addition, `max_tokens` acts as a hard limit on thinking and text together, so a value that is too low cuts off the answer.